**No grace period for a replaced `refresh_token`**

A `refresh_token` from signing in with Claude, a Beta Service, is replaced by each refresh. The response delivers a new one, and the previous value stops working without any grace period. Two practices follow for the app. It sends refreshes one at a time, and it never sends a token again after a response has replaced it. Breaking the second rule carries extra risk: presenting the replaced token might also end the newest tokens.